**Keys in Claude Code's `/btw` overlay**

The `/btw` overlay, which shows the answer to a side question in the Claude Code terminal, accepts these keys once the answer appears:

- `Space`, `Enter` or `Escape` dismisses the answer and returns to the prompt.
- `Up` and `Down` scroll the answer.
- `x` clears the list of earlier `/btw` exchanges shown above the current answer.
- `c` copies the answer to the clipboard as raw Markdown.

Use `c` instead of mouse selection, which captures the hard-wrapped terminal rendering rather than the source text.